# How to return to earlier work in Claude Code: resume or fork

Claude Code records each conversation, called a session, on your machine while you work. Every message, tool use, and result goes into a plaintext JSONL file under `~/.claude/projects/`. That record is what makes rewinding, resuming, and forking possible. Claude Code also takes snapshots of the files Claude edits.

## Continue the same conversation

Resume when you want to pick up where you stopped. Either command does it:

```bash
claude --continue
claude --resume
```

The session reopens under its existing session ID, and your new messages are appended to the conversation already there.

## Find the session you want

Open the `/resume` picker. A session is tied to the directory it ran in, and by default the picker lists sessions from the current worktree. If the one you need is missing, use the picker's keyboard shortcuts to widen the list to other worktrees or other projects.

## Branch off without changing the original

Fork when you want the same starting history but a separate future. Use the `--fork-session` flag or the `/branch` command. Claude Code copies the history into a new session ID, and the original session stays as it was.

## Compare the two

| | Resume | Fork |
| - | - | - |
| Command | `claude --continue` or `claude --resume` | `--fork-session` or `/branch` |
| Session ID | Same | New |
| Original conversation | Grows with new messages | Unchanged |